An estimator who receives unstated fields and contradictory fields mixed in one list cannot act until the list has been re-sorted. That puts back the very work a structured intake is supposed to take away. For this reason, the customer-inquiry-intake skill in Anthropic's Claude for Manufacturing plugin cautions against collapsing the two kinds, which it calls missing (nobody said) and ambiguous (two sources disagree), into one list.